Auto mode in Claude Code received a display change in version 2.1.126: the spinner turns red when a permission check stalls, where before it looked as though the tool was running. The same release changed host-managed deployments, identified by `CLAUDE_CODE_PROVIDER_MANAGED_BY_HOST`, so that they no longer auto-disable analytics on Bedrock, Vertex and Foundry.